Suppose an agent built on Claude Fable 5.1 condenses its first forty messages with a homemade summarizer and resends its last five turns, thinking blocks included. Those blocks were produced after the original forty messages, which are now gone, so they no longer match the conversation. The mechanism that catches this is the preserved-thinking prefix check, and it applies anywhere that check runs, with or without on-demand compaction. Reasoning in the last five turns can survive if the Claude API writes the summary through compaction (beta header `compact-2026-09-04`) and the other conditions for kept thinking hold.